**Claude Fable 5.1 and Claude Mythos 5.1**

Claude Fable 5.1 (`claude-fable-5-1`) launched on September 1, 2026, as the successor to Claude Fable 5. It is meant for long-running agentic coding, knowledge work, and research. Claude Mythos 5.1 (`claude-mythos-5-1`) launched alongside it for Project Glasswing participants. The two models share these specifications:

- Context window: 1M tokens by default
- Max output: 128k tokens
- Adaptive thinking: always on
- Price: $10 / $50 USD per MTok (million tokens), the same as Claude Fable 5